The computer use tool on Claude Platform on AWS lets Claude work a desktop environment with screenshots, mouse actions, and keyboard input. Through the Messages API on that platform it is available, not beta, for Claude Fable 5.2, Fable 5.1, Fable 5, Opus 5.6, Opus 5.5, Opus 5, Opus 4.8, Sonnet 5.6, Sonnet 5.5, Sonnet 5, and Haiku 5.5. No Claude Mythos model is listed for it on Claude Platform on AWS.